Server-wide `web_tools` settings and per-agent restrictions together determine what an agent can read on the web on a self-hosted Claude Managed Agents server. The per-agent web search and web fetch restrictions behave just as they do on the hosted service. The `web_tools` limits are optional and apply to every agent on the server. When an agent conflicts with them, for example by listing a domain that the server doesn't allow, the server refuses to save that agent.